**Q: I'm pulling the history of a Managed Agents session from the Claude API. Which events tell me what state the session was in?**

The List Events endpoint in the Claude API's Managed Agents beta, `GET /v1/sessions/{session_id}/events`, can return four session status events:

- `session.status_running`: the session is actively running and the agent is working.
- `session.status_idle`: the agent has paused and is awaiting user input.
- `session.status_rescheduled`: the session is recovering from an error state and is rescheduled for execution.
- `session.status_terminated`: the session has ended, through either an error or completion.

Each of the four carries an `id` and a `processed_at` timestamp. A terminated event can follow success as well as failure, so seeing one does not prove that something broke. To fetch only the status events you care about, filter with `types[]`:

```
GET /v1/sessions/{session_id}/events?types[]=session.status_idle&types[]=session.status_terminated
```